**`kubectl logs` and `docker compose logs` ahead of a key change**

These commands save the logs of self-hosted Claude Managed Agents before the restart that applies a new server API key. That restart erases the logs, and you need them to check for misuse.

```bash
# Kubernetes
kubectl -n cma-server logs -l anthropic.com/role=server --prefix --tail=-1 > incident.log

# Docker Compose
docker compose logs --no-color > incident.log
```

Because someone may have used the publicly known sample key, also revoke every environment key that you don't recognize, and look for changes to your agents and vault credentials.